**Failure messages in the new look of Claude Code in VS Code**

The new look of Claude Code in VS Code changed how it showed failures in version 2.1.334 (December 1, 2026). Failed slash commands, edits, reads and MCP calls began stating plainly what went wrong, as did blocked tool calls and crashes. Steps that never ran said so. In the same release, many permission cards for commands started explaining why a command couldn't be checked or needed care.